**Briefing: Source, Scope and Shelf Life of a wage-hour-qa Answer**

*For HR business partners and employment counsel using the employment-legal plugin from Anthropic's claude-for-legal repository on GitHub.*

The wage-hour-qa skill instructs Claude to answer wage-and-hour and employment questions for a specific state or country. Three of its stated limits affect how far an answer can be relied on.

**Where the rule comes from.** Claude is told not to state a rule from memory. Every answer is meant to rest on a primary source, meaning a statute, regulation, wage order or case, that has been researched, cited and verified for currency. The skill's reasoning is that wage-and-hour thresholds, exemption criteria and final-pay timing change frequently and vary meaningfully by state.

**How much ground it covers.** An answer addresses the relevant jurisdiction, or jurisdictions if more than one is relevant. A 50-state survey is not part of the default response, and a user who wants one has to ask for it. An answer given for one state may not apply as written to an employee who works in another.

**How long it lasts.** The skill does not track when an answer changes. Many rules index or change year over year, and once a threshold indexes or the law shifts, the earlier answer is stale. The remedy in the skill's own words is "Re-ask for current." A user who saved an answer and needs it again later should put the question to the skill again to get the rule then in force.